Design and Slides are features of Claude Desktop on third-party (3P) that let a user ask Claude for a slide deck or a design, such as a wireframe, and then edit the result directly in the artifact. An organization can add design systems, which supply brand and style templates that Claude follows when it creates designs and slides. Both features require Claude Desktop 4.16336.0 or later, and both are off by default.